"Runs on your computer" is how the Claude marketplace describes the MCP component of one feature-management plugin for Claude Code. That component is an Unleash MCP server, shipped inside the plugin and operating on the user's own machine. It supports skills for tasks such as creating flags and planning rollouts. The plugin that bundles this server is Unleash Feature Flags.